An independent researcher expects to run a great many adversarial prompts and worries about paying for all of them, and about whether her test target matches what is really deployed. Anthropic's Model Safety Bug Bounty Program, run through HackerOne, addresses both concerns for its participants. To help with red-teaming, which here means deliberately trying to jailbreak the safeguards, Anthropic provides access to a free model alias. The alias reflects the model and classifiers that are live on Anthropic's latest, most advanced model. There is one firm condition: use of the free alias must be limited to performing authorized red-teaming activities. She could not, for example, borrow it to power a side project or to draft her everyday email.